**Q: I'm new to this. From what I can tell, the SpotDraft plugin for Claude has a way to remove a legal intake as well as make one. Have I got that right?**

You have. The SpotDraft plugin, which connects Claude to a SpotDraft workspace, lists four legal intake tools in the Claude marketplace: `create_legal_intake`, `delete_legal_intake`, `get_legal_intakes` and `get_legal_intake_by_id`. One is named for creating, one for deleting and two for retrieval. Of the plugin's 24 tools, `delete_legal_intake` is the only one whose name begins with `delete_`. The listing's description also mentions this area, stating that Claude can query legal intake requests and tasks.